The reuse rule in the `/claude-api build-eval` workflow governs how an eval for a Claude-powered application treats existing work. An eval consists of input examples, a way to run the app on each input, and a way to grade each output. The rule says to use any piece that already exists and build only the missing ones. Test cases count even as an informal spreadsheet, and so do a scoring function or a harness script. An existing grader gets wrapped, and its logic is not rewritten.